**Q: Surprised here. My Claude Managed Agents lead has exactly two entries in `subagents.predefined_agents`, yet it kicked off a big background job with many agents. Bug?**

That's the default behavior of the `multiagent_20261001` type. The list adds agents that the lead can call, but it doesn't shut off the other routes. Two things stay on until you disable them. The lead can still delegate to inline agents, which are unsaved agents it defines while handing out work. Dynamic workflows also remain enabled, so it can plan large work that runs many agents in the background.

Each is turned off on its own. Setting `subagents.inline_agents` to `{"type": "disabled"}` stops inline delegation, and workflows are controlled by the separate `workflows` setting. Managed Agents is a beta (`managed-agents-2026-04-01`), and this type isn't available on Amazon Bedrock.